**Same code, two environments, different Files response types**

*Staging has Python SDK 1.2.0 and production has something older. Both call `client.beta.files`. Shouldn't "beta" mean one fixed shape?*

It doesn't, because the installed SDK release decides. Each Anthropic SDK has a release where the beta Files namespace dropped the `files-api-2025-04-14` header, and for Python that is 1.2.0. From there on, the namespace returns the stable Files API shapes under `Beta`-prefixed type names, so a list comes back as `{ data, next_page }`. Earlier releases have types matching the old header's shapes, where a list is `{ data, has_more, first_id, last_id }`.

If production code depends on the older types, keep it on a release before 1.2.0 until you have migrated off them, and pin staging to match.